Scribe MCP lists 11 tools on its Claude marketplace page. Among them are two that refer to teams, `list_teams` and `list_team_folders`, and one for feedback, `send_feedback_to_scribe`. The remaining eight tools of this Scribe connection for Claude have names referring to documents or to activity.